**Badge, banner, token: when an MCP tunnel's page shows several of these, which one wins?**

The banner or token decides. If the page of a Claude Enterprise MCP tunnel shows "This is a beta tunnel", "Use connect tokens for this tunnel" or a **Beta token**, choose the migration path from that signal and not from the **Beta** badge.

In these cases, complete the research preview checks before starting the path:

1. Confirm that your organization has access to MCP tunnels, since research preview access doesn't carry over.
2. Have an Owner revoke any Tunnels API key that you installed with.
3. Add an IP allowlist entry for an install that uses a connect token.
4. On release 3.0.0 or later, don't rotate a Beta token for an upgrade, because that disconnects the tunnel clients using it.